**Q: So say the legal-response skill in Anthropic's legal plugin decides my situation is too sensitive for a template. Do I get anything back, or what exactly happens next?**

When an escalation trigger is detected, meaning a characteristic that makes a templated reply unsuitable, the skill tells Claude to follow five steps:

1. **Stop**: do not generate a templated response.
2. **Alert**: inform you that an escalation trigger has been detected.
3. **Explain**: describe which trigger it was and why it matters.
4. **Recommend**: suggest the appropriate escalation path, which is senior counsel, outside counsel or a specific team member.
5. **Offer**: provide a draft for counsel review rather than a final response.

That draft must be clearly marked "DRAFT - FOR COUNSEL REVIEW ONLY".